The Prompt Generator is a tool that Anthropic introduced on May 10, 2024. Its main purpose was to help users create prompts tailored to specific tasks. This date and purpose come from the evaluation set of the Claude Cookbook guide on retrieval augmented generation, published July 2, 2024, whose questions and reference answers drew on the Claude documentation of that time.